**Five declarations that produce `reach: privileged`**

`reach: privileged` in the Claude Enterprise Plugins API applies to a plugin version that is not `remote` and declares any of these, among other conditions:

* A hook of any type, including one that posts to a URL
* A monitor, a background command that keeps running during a session (`monitors/monitors.json` counts)
* An LSP (Language Server Protocol) server (a root `.lsp.json` counts)
* A workflow, a script Claude Code can run (any file in a root `workflows/` folder counts)
* Settings applied to the member's app

These run or take effect where the member's session runs, which can be the member's own computer. Some can still send data elsewhere.